Before each performance, a community theater's stage manager asks a backstage app for the pre-show checks: props, lights, microphones, doors. She wants items to tick off, but the app answers in paragraphs. It runs on Claude Sonnet 5.6, and its system prompt includes a rule copied from another project that begins:

```text
DO NOT use ordered lists (1. ...) or unordered lists (*) unless:
```

Claude Sonnet 5.6 follows formatting instructions very closely, so an anti-list rule carries a lot of weight with this model, and strict formatting prompts can suppress structure that content needs. If you want lists from Claude Sonnet 5.6, take the rules against them out of the prompt. For this app, that means deleting the copied rule and any similar line discouraging bullets or numbering.